Claude Desktop accepts whatever a Claude for Government host delivers, connectors and on-device helper scripts included, with no prompt when the bootstrap address (the URL pointing the app at that host) comes from machine-wide device management. A hand-configured machine can be given this level of trust through a switch that appears once **Bootstrap config URL** is filled in. The switch should stay off, and an administrator who enables it anyway should verify beforehand that the address is on the agency's Claude for Government host. Its label is **Trust bootstrap-delivered settings**, and its key is `trustBootstrapDelivery`.